The IT lead at a research institute is deciding which teams should hear about a newly installed protocol-drafting tool, and she does not want to email all four hundred staff. The README of the Clinical Trial Protocol skill in anthropics/healthcare names three groups of target users: clinical researchers, regulatory affairs professionals and protocol writers. The skill is part of the Claude for Healthcare plugin, whose table of skills lists its audience as pharma. It runs in Claude Code and generates preliminary protocols for phase 2 or 3 trials of medical devices or drugs. She sends her note to the investigators, the regulatory affairs office and the staff who write protocols. She adds that the plugin is experimental and that the README calls professional consultation with trial experts, biostatisticians and regulatory specialists essential.